# Team memo: dated tool classes in our Claude API Java code

Many tool classes in the Claude API Java SDK end in a date, and autocomplete offers look-alike names. This memo records which class goes with which feature. All four features below are non-beta and use `client.messages()`.

**Code execution appears under two dates.** Agent Skills use `CodeExecutionTool20260521` together with `ContainerParams` and `SkillParams`, and the files that result are fetched with `client.files().download(fileId)`. Programmatic tool calling uses `CodeExecutionTool20260120` with `Tool` and `ContentBlockParam`. Its date shows up again in the constant that permits code execution to call our tool:

```java
// on the tool
.addAllowedCaller(Tool.AllowedCaller.CODE_EXECUTION_20260120)

// on the next request
.container(response.container().get().id())
```

**Web search also has two dates, chosen by model and platform.**

| Deployment | Class |
|---|---|
| Claude 4.6 and later models, Fable and Mythos included | `WebSearchTool20260318` (dynamic filtering) |
| Older models | `WebSearchTool20250305` |
| Vertex | `WebSearchTool20250305` |
| Foundry deployments hosted on Azure | `WebSearchTool20250305` |

`WebSearchTool20260318` comes from `com.anthropic.models.messages`.

**Tool search repeats its date in a type constant.** The class is `ToolSearchToolRegex20251119`, from that same package, and the builder call sets the type explicitly:

```java
.addTool(ToolSearchToolRegex20251119.builder()
    .type(ToolSearchToolRegex20251119.Type.TOOL_SEARCH_TOOL_REGEX_20251119)
    .build())
```